**I assumed Claude can only hand me a CSV, and then I have to rebuild the formulas in Excel myself. Is that true in Cowork?**

No. Claude Cowork can generate actual Excel files with working VLOOKUP formulas, conditional formatting, and multiple tabs, not just CSVs that you have to fix afterward.

Cowork is Claude's mode for complex, multi-step tasks, available on the paid plans (Pro, Max, Ultra, Team, and Enterprise). Describe the workbook you want in your task. For example, ask for one tab of orders, a second tab of prices, a VLOOKUP that pulls each price into the orders tab, and conditional formatting that highlights the largest totals. Creating files takes more of your usage than a quick question does.